The Type plugin, by the account of its Claude marketplace listing, links Claude to four kinds of team material: conversations, documents, skills, and business tools. Type itself is a shared workspace for teams, and the listing gives the reason for the connection as letting the user "move from understanding the work to getting it done."